The `always_allow` permission sets the limit for one shortcut in Claude Managed Agents (beta): running a custom tool directly from its `agent.custom_tool_use` event without looking at the call's permission outcome. This Python branch takes that shortcut, with `deploy` as the client's own function:

```python
case "agent.custom_tool_use" if event.name == "deploy":
    threading.Thread(target=deploy, args=(event.id, event.input)).start()
```

Nothing here checks whether the call is permitted, so the program should be used only with tools on `always_allow`. Custom tools created through the API have that setting by default.